Suppose a teacher looks at their regular data work, such as analyzing student performance or reviewing attendance, and decides which parts can safely go to AI and which have to stay with them. In the Claude Academy course AI Fluency for K-12 Educators, that move is called Delegation. The term covers the choices made before AI is involved: picking the task, selecting the tool, choosing the data and marking what will not be handed over. Checking and owning the output afterward goes by a different name, Diligence.